A greenhouse monitoring startup has already uploaded a sensor log with `client.Beta.Files.Upload` and holds its ID. The developer now wants each new agent run to begin with that log attached at a path he chooses.

Claude Managed Agents treats the attachment as a session resource, and mounting is how an uploaded file is placed in a session. In the Go SDK, the `Resources` field of `anthropic.BetaSessionNewParams` takes the file through the `OfFile` variant, with `FileID` and `MountPath`. It is passed to the beta call `client.Beta.Sessions.New` together with `Agent` and `EnvironmentID`:

```go
session, err := client.Beta.Sessions.New(ctx, anthropic.BetaSessionNewParams{
    Agent: anthropic.BetaSessionNewParamsAgentUnion{
        OfString: anthropic.String(agent.ID),
    },
    EnvironmentID: environment.ID,
    Resources: []anthropic.BetaSessionNewParamsResourceUnion{{
        OfFile: &anthropic.BetaManagedAgentsFileResourceParams{
            FileID:    file.ID,
            MountPath: anthropic.String("/data.csv"),
        },
    }},
})
if err != nil {
    panic(err)
}
```

`FileID` is a plain string taken from the upload, while `MountPath` is wrapped in `anthropic.String`. The `agent` and `environment` values refer to objects created beforehand.